A procurement platform produces supplier-contract summaries with Claude through the Claude API. Its product lead describes a good summary in plain terms: the facts are right, nothing important is missing, and it reads as one connected account. The developer wants scores on those qualities across hundreds of test summaries after each prompt change.

LLM-based grading fits this goal. In this method a large language model, such as Claude, evaluates the quality of generated summaries against a scoring rubric, a written set of criteria for awarding scores. The rubric can be tailored to the product's specific needs and can assess factors such as accuracy, completeness and coherence, which match the lead's three demands.

The developer writes a rubric around those factors, has Claude grade the generated summaries against it, and uses the results in the empirical evaluation that guides prompt optimization before production.